**Q: I thought Claude Code hooks could only live in settings files or plugins. A teammate says they put one inside a skill. Is that real?**

Your teammate is right. Settings files and plugins are two places for hooks, but Claude Code also lets you define them directly in skills and in subagents, using the YAML frontmatter at the top of the file. The configuration format matches settings-based hooks, so you write the familiar structure of event, matcher, and handler list under a `hooks` key.

How long these hooks stay registered depends on the component. A subagent's hooks run only while that subagent is running, and a skill's hooks don't run until you or Claude invoke the skill.